**Q: I changed the Claude app's display language, but the voice still talks to me in the old one. What did I miss?**

The display language and the voice language are separate settings, and changing the first does not change the second. To set the language for Claude voice mode, go to Settings > General, find Voice > Language, and choose the language you want.

There is also a way to do it mid-conversation: while you are in voice mode, ask Claude to switch languages. Languages other than English are supported on all plans and on Claude Mobile, Claude Desktop, and the web, and that support is in beta.